**Q: We want Claude Code restricted to Amazon Bedrock, and we've enabled the Mantle endpoint as well. Does listing `"bedrock"` take care of both?**

It doesn't, because Mantle needs its own entry. In Claude Code v2.1.285 or later, the `allowedProviders` key in endpoint-managed settings limits which API providers a managed machine may use. This `managed-settings.json` allows only Amazon Bedrock:

```json
{
  "allowedProviders": ["bedrock"]
}
```

Since you also enable the Mantle endpoint, list `"mantle"` too:

```json
{
  "allowedProviders": ["bedrock", "mantle"]
}
```

The provider list isn't always the whole configuration. Some endpoints also need an endpoint variable set in a managed `env` block.